**Repository settings stay active during a scan**

A repository's `.claude/` settings and hooks remain in effect while it is being scanned or fixed, as do its `.git/config` and whatever else the Claude Code session loads from the directory. The reason is that the work happens in the user's own session, with the user's permissions and without any isolation supplied by the plugin. This is how the Claude Security plugin for Claude Code operates, as its security policy describes.